**Nightly batch job, Claude Haiku 5.5, mixed document sizes. One batch rate or several?**

Two. The Batch API, which processes large volumes of requests asynchronously at a 50 percent discount on input and output tokens, follows the prompt-length pricing of Claude Haiku 5.5. MTok means one million tokens.

| Prompt length | Batch input | Batch output |
| --- | --- | --- |
| Up to 100,000 tokens | $0.05 / MTok | $0.25 / MTok |
| Over 100,000 tokens | $0.25 / MTok | $1.25 / MTok |

The long-prompt row is five times the short-prompt row for both input and output. Since each request is priced on its own, your small documents get the first row and your very large ones get the second. Prompt length includes every input token, cache reads and cache writes among them.